# Shape of a Get Chat Project Usage response

Get Chat Project Usage, the Claude API endpoint at `GET /v1/organizations/analytics/apps/chat/projects`, answers a successful request with status 200 and a JSON object that has two top-level fields. `data` is an array of rows describing per-project activity. `next_page` is the cursor for the following page of results, a string or null when nothing remains. The endpoint is available on a Claude Enterprise plan to API keys with the `read:analytics` scope.